# Glossary: MCP and interaction terms in the Claude Agent SDK for TypeScript

**Tool annotations.** Hints that describe an MCP tool's character. Version 0.2.27 gave the `tool()` helper function optional `annotations` support for four of them: readOnlyHint, destructiveHint, openWorldHint and idempotentHint.

**`McpServerStatus`.** The type that reports on an MCP server. Version 0.2.21 extended it for richer introspection with `config`, `scope` and `tools` fields, and added `disabled` to its statuses.

**`reconnectMcpServer()` and `toggleMcpServer()`.** Two methods for managing MCP server connections, introduced together in 0.2.21.

**Elicitation.** A request for input that comes from an MCP server. Programmatic handling arrived in 0.2.76, which added MCP elicitation hook types.

**`SDKElicitationCompleteMessage`.** The system message that 0.2.76 added alongside those elicitation hook types.

**`planFilePath`.** A field on the input of the `ExitPlanMode` tool, added in 0.2.76 for hooks and SDK consumers.

**Permission suggestions.** The options that an app can display when approval is needed. Version 0.2.49 started populating them when safety checks trigger an ask response.

**`cancel_async_message`.** A control subtype from 0.2.76 that drops a queued user message, identified by UUID, before it executes.

The entries differ in who acts first. With an elicitation the MCP server asks for input, and with an ask response a safety check prompts the question. Reconnecting, toggling and cancelling are actions that the host application takes, while annotations are supplied by the developer when defining a tool.